When Claude Code opens a WebSocket connection to a loopback destination, meaning `localhost`, `::1`, or an address in `127.0.0.0/8`, the proxy is always left out. This happens without any configuration on your part. For these WebSocket connections, then, there is no need to add a loopback address to the proxy bypass list, which Claude Code reads from the `NO_PROXY` environment variable.